**Code review: normalizing a Claude bounding box**

*A pull request divides Claude's pixel boxes by 924×1316 because "that's what the model sees." Approve?*

Request a change. The 924×1316 figure includes the empty padding Claude adds at the bottom and right to reach a multiple of 28 px. The page content covers only the resized 924×1307 region, so that is the correct divisor for both normalizing and rescaling. With the padded height, the bottom of the page (y = 1307) normalizes to about 0.993 instead of 1.0, and every other y value shrinks in the same proportion. The corrected Python:

```python
resized_w, resized_h = 924, 1307  # resized size, before padding
x1, y1, x2, y2 = 100, 200, 800, 1307
normalized = [x1 / resized_w, y1 / resized_h, x2 / resized_w, y2 / resized_h]
```